Marisol runs a community food bank. Last winter she had Claude draft rules for how her staff may use AI tools, put a reminder on the calendar for twelve months later, and filed the document away. By spring, two teams were asking about tools that the rules never mentioned.

Claude Academy's "Generate an AI policy" use case cautions that the AI landscape changes rapidly, so a fixed review date is not enough for an AI usage policy drafted with Claude. The yearly review stays, and Marisol adds triggers, meaning events that prompt an update between scheduled reviews. In her conversation with Claude she can write: "Keep the annual review, and add triggers for interim updates when we adopt new AI tools, after policy violations, when regulations change, or based on sector guidance."